Chat history in Claude for M365 can be keyed to a per-installation identifier or to a one-way hash of the user's Entra ID object ID. Both values are kept with the settings, the active sign-in profile, and the onboarding and terms flags. For an organization with sensitivity label checks on, the same place records its linked Microsoft Entra tenant IDs, its blocked label IDs, and the time of the last check. All of this sits in the add-in's local storage, whose scope is the browser profile.